**Q: Why are there separate categories for orphans and one-sided records? Both are just rows with no partner.**

Both have a well-formed key that no normalization matches, but they mean different things. In the data-consolidate skill of Anthropic's Claude for Manufacturing plugin, a Class 1 orphan record references a key that does not exist on the other side, such as production output against work order `WO-88213` when NetSuite has no such order. A Class 6 genuine one-sided record has an absence consistent with its own type and dates, such as an ERP part that has never been produced. An orphan is a problem, and a one-sided record generally is not. The skill keeps the two clearly distinct because conflating them makes the whole report look like noise.